Lesson 39 of AI Fluency for Scientists (beta) on Claude Academy starts its exercise by asking Claude for candidate decision rules, which state what a better benchmark result would change. Learners go to their course chat and send this prompt:

```
Run my benchmark, and look at the items you fail. If a future model passed them reliably, what could I do differently in my work? Give me three rules in this form: when this item passes this reliably, I will make this change and keep this check.
```